**Three decisions before finishing Enterprise Frontier Safeguards setup**

Enterprise Frontier Safeguards (EFS, beta) setup on Claude Platform calls for three decisions in advance. The first is whether to accept the EFS terms. The second is how each Claude organization is used, either internal use or customer use, answered according to its real use. The third is which organizations to link to the company in the Verification Portal, or to create there. An approved company settles these before starting the portal's setup prompts.